**Q: Minimum arguments for an `anthropic_beta_deployment` in Terraform?**

Four are required by the Anthropic Terraform provider: `agent`, `environment_id`, `initial_events` and `name`. The `agent` argument takes an `agent` object holding the agent's `id` and an optional `version`, and the agent must exist and not be archived. The `name` is a human-readable name for the deployment. With sample IDs and text, a configuration using only those four looks like this:

```terraform
resource "anthropic_beta_deployment" "example_beta_deployment" {
  agent          = { agent = { id = "agent_011CZkYpogX7uDKUyvBTophP" } }
  environment_id = "env_011CZkZ9X2dpNyB7HsEFoRfW"
  initial_events = [
    {
      user_message = {
        content = [
          {
            text = { text = "Compile yesterday's orders into report.md." }
          },
        ]
      }
    },
  ]
  name = "Daily order report"
}
```

Other arguments, such as `schedule` and `budget`, are optional.